`UnmarshalJSON` on an Anthropic Go SDK parameter struct, such as `MessageNewParams`, fills the fields but does not preserve everything for a later marshal. Three things can disappear without an error:

- keys that the struct does not define
- variants that the SDK does not know, for most union types
- an explicit `null` on a field whose type is not `param.Opt[T]`, the type of most optional primitives

For `MessageNewParams`, following it with `param.SetJSON` (SDK v1.20.0 or later) attaches the raw JSON and avoids the loss.